**Silencing subagent status updates in one deployment**

Andre operates a shared analytics agent whose code asks for short updates on what its helper agents are doing. The updates suit the dashboard, but the batch deployment runs the same code, and nobody reads them there. He doesn't want to fork the code.

The Claude Agent SDK for TypeScript has an override. The `agentProgressSummaries` option asks for subagent progress summaries, and `CLAUDE_CODE_DISABLE_AGENT_PROGRESS_SUMMARIES` turns them off when set to `1`, even when `agentProgressSummaries` is `true`. The release notes for version 0.3.323 listed it as available since 0.3.318.

Andre sets it for the batch deployment only:

```
CLAUDE_CODE_DISABLE_AGENT_PROGRESS_SUMMARIES=1
```

The dashboard deployment leaves it unset and keeps `agentProgressSummaries` at `true`.